**Q: I'm new to this. When my Zoom socket drops, how long should I wait before trying again, and how many times?**

The Zoom plugin's WebSocket guide, in Anthropic's knowledge-work-plugins repository, recommends exponential backoff with jitter. Exponential backoff doubles the wait after each attempt, and jitter adds a small random amount. Its `ReconnectingWebSocket` example uses a base delay of 1 second (`baseDelay = 1000`), a maximum delay of 30 seconds (`maxDelay = 30000`) and at most 10 attempts (`maxReconnectAttempts = 10`). The delay is computed like this:

```javascript
const delay = Math.min(
  this.baseDelay * Math.pow(2, this.reconnectAttempts) + Math.random() * 1000,
  this.maxDelay
);
```

Once 10 attempts are used, the example logs "Max reconnection attempts reached" and stops scheduling reconnects.